A webhook endpoint can have a short label and a set of notes, and either may be missing. When the Anthropic Terraform provider lists an endpoint that was given no label or no notes, the corresponding value comes back as an empty string. The label is read from `name` and the notes from `description`, both on entries in `items` of the `anthropic_beta_organization_webhooks` data source.